**Q: My `siege` run didn't settle the problem, and the body of `proof.md` is full of special cases and reductions with complete proofs. Why give them so much room instead of a brief appendix?**

The `siege` skill in the math-proof Claude Code plugin states its reason in the DRAFT BRIEF, the instructions for writing `proof.md`. For a goal the attempt did not settle, the skill holds that a referee judges it by the reductions and partial results it actually establishes, "so these are the document, not side notes". The requirement to write them in the body applies in the FULL tail, one of the skill's post-round sequences, when the run reached the escalation round ESC_ROUND and the newest [GOAL] line in the claims ledger is not certified.